`PermissionDenied` is a Claude Code hook, introduced in version 2.1.89 (April 1, 2026), that fires after the auto mode classifier denies an action. The hook can tell the model that it may retry by returning:

```
{retry: true}
```

In that same version, commands denied in auto mode started to show a notification and to appear in `/permissions` → Recent tab, where pressing `r` retries them.